Kwame builds an agent product on the Model Context Protocol and wants to change what happens when a long-running job moves from one stage to the next. Since status updates cross the network, he wonders whether the transport people decide this.

They do not. For the MCP Transports Working Group, the application-layer behavior of MCP primitives is out of scope. That covers tools, resources, prompts, tasks, agents and events, and it includes application state, application-session meaning, task lifecycle, and event or subscription semantics. Kwame's idea is a task lifecycle change, and Tasks are owned by the Tasks and Events WG.

One exception could bring Transports in. The group coordinates where those features depend on binding or message-flow behavior. If his change needed something new from the way a transport binding delivers messages, Transports would coordinate on that part without owning the feature.